**Scheduling a Sonnet 4.5 migration for December: too late?**

*My sprint board has "move off Sonnet 4.5" in the first week of December 2026. We call it through the Claude API. My lead says that's cutting it close, but I figured deprecated models linger.*

The first week of December falls after the scheduled retirement. Anthropic announced the deprecation of Claude Sonnet 4.5 (`claude-sonnet-4-5-20250929`) on September 30, 2026, and set its retirement on the Claude API for November 30, 2026. The migration therefore had to be planned for before that date. In the same notice, Anthropic recommended Claude Sonnet 5.5 as the model to move to.